# Decision guide: does Claude's live translation fit this conversation?

Live translation is the Claude feature for speaking in person with someone whose language you don't share. Both of you use one phone, and Claude shows every translation on screen and speaks it. These questions settle whether it suits the occasion.

**What is at stake?** If the situation is medical, legal, or an emergency, don't rely on live translation, since Claude can make errors when translating. An everyday exchange, such as asking a shopkeeper about opening hours, falls outside that warning.

**Do your plan and device qualify?**

| Requirement | What qualifies |
|---|---|
| Plan | Pro, Max, or Ultra |
| Apple device | Claude for iOS, on iPhone only |
| Android device | Claude for Android |
| Release stage | Beta |

**Is it fine for the audio to play out loud?** The feature relies on the speaker and microphone built into the phone, and connecting headphones doesn't change that. Someone who hoped to listen through earbuds will hear the translations from the phone's speaker instead.

**Do you have usage to spare?** Live translation counts toward the regular usage limits of your plan.

**Do you need a recording or a written record?** You get text, not audio. After what both people say has been converted to text, Anthropic deletes the audio, and it does so even if you have chosen to share your voice recordings. The text stays in your chat history, and live translation chats aren't used for training.